Hannah is building a sidebar for real estate agents that shows each agent's own past phone conversations, keeps that view in step with Zoom, and lets an agent remove a stray test entry.

Three per-user call history endpoints in the Zoom Phone API fit those three jobs. They appear in the Phone reference of the partner-built Zoom plugin, which lives in Anthropic's knowledge-work-plugins repository:

```
GET    /phone/users/{userId}/call_history               phoneUserCallHistory
GET    /phone/users/{userId}/call_history/sync          syncUserCallHistory
DELETE /phone/users/{userId}/call_history/{callLogId}   deleteUserCallHistory
```

The operation `phoneUserCallHistory` gets a user's call history. The operation `syncUserCallHistory` syncs it, and it is also a GET, with `/sync` appended to the path. To delete, Hannah calls `deleteUserCallHistory`, noting that the path parameter is named `callLogId` even though the path is under `call_history`. Every request starts from `https://api.zoom.us/v2` and needs the agent's `userId`.